**Does it matter which `axt-verify` release I'm on? I was planning to upgrade whenever convenient.**

It matters. `axt-verify`, Anthropic's open-source verifier for the Access Transparency transparency log (beta), rebuilds only the leaf versions that existed when the release came out. A leaf version is the fixed set of event fields encoded in a log entry.

| Leaf version | Releases that rebuild it |
| --- | --- |
| `0x01` | Every release |
| `0x02` | `v0.2.0` and later |

Assume your log may begin writing a new version at any moment after a release that rebuilds it is published. Install such a release as soon as it appears, without waiting for a convenient window.